`code_execution_result` is one of the three objects that can fill the `content` of a `code_execution_tool_result` block in the Claude Messages API. It has two string fields, `stdout` and `stderr`, and a numeric `return_code`. It also has its own `content` field, an array of `code_execution_output` items, and every item in that array carries a `file_id` string.

```json
{
  "type": "code_execution_result",
  "stdout": "done\n",
  "stderr": "",
  "return_code": 0,
  "content": [{"type": "code_execution_output", "file_id": "FILE_ID"}]
}
```